# Worked example: stamping the clock onto a lead agent's messages

The Claude Cookbook latency recipe (Python) gives a lead agent and its helpers time awareness through the Messages API alone. One team clock starts with the task, and a clock line is appended to the newest user message before every call, without breaking prompt caching.

```python
def stamp_elapsed(messages: list[dict], clock: TeamClock) -> str:
    line = clock.note()
    last = messages[-1]
    content = last["content"]
    if isinstance(content, str):
        last["content"] = [{"type": "text", "text": content}, {"type": "text", "text": line}]
    elif content and content[-1].get("type") == "tool_result":
        content[-1]["content"] += f"\n\n{line}"
    else:
        content.append({"type": "text", "text": line})
    return line
```

`TeamClock` is the recipe's stopwatch class: it stores `time.monotonic()` on creation and takes an optional budget. Its `note()` method returns a whole-second line, `[elapsed 192s]`, or `[elapsed 192s / 600s]` when a 600-second budget is set.

**First turn.** With a demo clock wound back 192 seconds, the string prompt becomes two text blocks:

```python
[{'role': 'user',
  'content': [{'type': 'text', 'text': 'Find the best settings for our process.'},
              {'type': 'text', 'text': '[elapsed 192s]'}]}]
```

**A later turn.** Suppose the lead calls `create_subagents`, its tool for spawning helpers, and then `wait_for_message`, which every agent has alongside `send_message`. These client-side tools come from the Async multi-agent orchestration cookbook, and messages pass through an in-memory hub, which also stores per-agent tool-call counts and the run's log. A helper finishes, and its final answer reaches the lead automatically. The newest user message now ends in a `tool_result` block, so the second branch extends that block's text with a blank line and, say, `[elapsed 252s]`.

**Any other ending.** The line is appended as a new text block.

Both stamps remain in the history, so the lead can see that 60 seconds passed between them.